**Q: I've allowed `160.79.104.0/21` for traffic from Anthropic. I also see mentions of `153.61.208.0/21` and `153.61.216.0/21`. Does my rule handle those, or do I need two more?**

Your existing rule doesn't cover either one, but a single added rule will. Both of those `/21` ranges sit inside `153.61.208.0/20`, the second of Anthropic's outbound ranges (the addresses it connects from when reaching your systems). Allowing the `/20` takes care of `153.61.208.0/21` and `153.61.216.0/21` together.

The complete pair of fixed outbound IPv4 ranges to allow is:

```text
160.79.104.0/21
153.61.208.0/20
```